# How to Send a First Request to the Zoom GraphQL API

These steps follow the GraphQL reference in the rest-api skill of the partner-built Zoom plugin, a Claude plugin in the anthropics/knowledge-work-plugins repository. Zoom's GraphQL API is in beta and serves every query from one endpoint.

**Step 1. Draft the query.** The Zoom GraphQL Playground at https://nws.zoom.us/graphql/playground has an interactive query editor with auto-complete and syntax highlighting. It also keeps a query history and includes embedded documentation and a schema explorer. Beta access is required to use it.

**Step 2. Send it with cURL.** POST to `https://api.zoom.us/graphql`. One header carries the OAuth access token as a bearer token, a second declares JSON content, and the body puts the GraphQL text in a `query` string:

```bash
curl -X POST https://api.zoom.us/graphql \
  -H "Authorization: Bearer ${ACCESS_TOKEN}" \
  -H "Content-Type: application/json" \
  -d '{
    "query": "query { users(first: 10) { edges { node { id email } } } }"
  }'
```

This request asks for the `id` and `email` of the first 10 users.

**Step 3. Read the body, not the status code.** According to the reference, the API always answers with HTTP 200, so a 200 does not show that the query worked. Failures are reported in an `errors` array inside the JSON response. The reference's sample failure looks like this:

```json
{
  "data": null,
  "errors": [
    {
      "message": "User not found",
      "locations": [{ "line": 2, "column": 3 }],
      "path": ["user"],
      "extensions": {
        "code": "NOT_FOUND"
      }
    }
  ]
}
```

In that sample `data` is `null`, and the error entry holds a `message`, `locations` with a line and column, a `path`, and a code under `extensions.code`.